"Is your app linked to my Claude account?" is a support question that a developer using Sign in with Claude (beta) may have to answer. The same developer might be storing users' refresh tokens, investigating a refresh that worked before and now fails, or cutting off one user's access after a token leak. Apps that read a user's details only at sign-in follow the plain sign-in flow, and an organization's billing link falls under linked customers. The support question and the three token tasks all concern the lasting app-to-account record called a sign-in connection.